**Q: Teams write scopes for Claude's Microsoft 365 connector: which tool needs what?**

The connector has four Teams write tools, which use three permissions:

- `teams_send_chat_message` sends a message in an existing Teams chat and requires `ChatMessage.Send`.
- `teams_send_channel_message` posts or replies in a Teams channel and requires `ChannelMessage.Send`.
- `teams_reply_channel_message` replies in a Teams channel thread and also requires `ChannelMessage.Send`.
- `teams_create_chat` starts a new Teams chat and requires `Chat.Create`.

Starting a chat and sending in an existing one are therefore separate permissions, while both channel tools share one. These tools are exposed when an organization enables write tools, and none of them changes Teams settings, memberships, or permissions.